**Why sandboxed cargo on Windows builds offline**

Cargo's downloads rely on the Windows TLS stack, and that stack does not function under the sandbox token. A blank, writable cache belonging to the sandbox account would therefore gain nothing. For that reason the Anthropic Sandbox Runtime (srt) README describes a read-only arrangement as the intended trade in its Windows alpha: cargo reuses the user's existing cache with `--offline`, giving up the ability to extend the registry cache or install binaries. The variable that directs cargo to that directory is `CARGO_HOME`.